An IT project lead plans to roll out Claude Code to two hundred analysts on Monday. Her draft schedule installs the tool first and has technicians copy the agency's configuration onto each machine later that week.

She should reverse that order. Claude Code, which is in early access in Claude for Government, relies on managed settings, an administrator-controlled configuration that sends users to the agency's sign-in. The settings should arrive before users start Claude Code for the first time, so that the very first launch opens the **Cloud gateway** screen, the single sign-in screen that connects to the Claude for Government gateway.

Hand-copying is also the second choice: wherever possible, the settings go out through the agency's device management system. Each device should get them in one location only. On a Mac, for instance, she picks either the system file or a configuration profile, and does not deploy both.